# Code review: inviting a managed user into RBAC groups on Claude Enterprise

The change under review invites a person to a Claude Enterprise organization through the Claude API and places them in one RBAC (role-based access control) group.

```bash
curl https://api.anthropic.com/v1/organizations/invites \
    -H 'Content-Type: application/json' \
    -H 'anthropic-version: 2026-10-21' \
    -H "Authorization: Bearer $ANTHROPIC_API_KEY" \
    -d "{
          \"email\": \"user@example.com\",
          \"role\": \"managed\",
          \"rbac_group_ids\": [\"$GROUP_ID\"]
        }"
```

**Body shape: approved.** Both required fields, `email` and `role`, are present, and `rbac_group_ids` is the one optional field. Of the five possible roles (`billing`, `claude_code_user`, `developer`, `managed`, `user`), Claude Enterprise accepts only `user` and `managed`.

**Scopes: please verify.** Inviting with `managed` requires `write:rbac_groups` on top of `write:members`. The non-empty group array separately requires the key to carry `write:rbac_groups`, so switching the role to `user` would not remove that need.

**Group array: add a guard.** It holds at most 100 IDs, and a non-empty array is accepted only when the Enterprise organization has RBAC groups. Membership starts when the invite is accepted.

**Owner access: not handled.** If a role attached to `$GROUP_ID` grants owner access, the call returns 400 `rbac_group_grants_owner_access`. The API does not add members to such a group, directly or through an invite, and it does not remove its members or delete it. If the API cannot finish checking for owner access, it changes nothing and returns 400 `rbac_group_owner_access_unconfirmed`, and repeating the request will not help. In both cases the script should tell the operator to make the change in the organization's admin settings in Claude.